A beekeeping advice app stores one trace ID in its database when a user starts chatting with its Claude Managed Agents session. A nightly job later sends hive-sensor readings to the same session, but looking up the stored ID never shows that work.

With OpenTelemetry tracing, a session's spans (its recorded steps) can be spread over several traces. This happens, for example, when an application sends a later request from a new root trace, as the nightly job does. A session can also have several threads when multiagent orchestration is on.

Instead of searching by trace ID, the developer groups spans by `anthropic.session.id`, which gathers the whole session and all its threads across traces. To isolate one thread, she groups by `gen_ai.conversation.id`, which holds the session thread ID.